**The naive baseline prompt**

A naive baseline prompt is the simple first prompt that Claude Academy's "Claude with Amazon Bedrock" course recommends writing when you begin prompt engineering. Its purpose is to establish a baseline, the starting result that you improve from. In the course's athlete meal plan example, the Python version asks one question and lists four inputs:

```python
prompt = f"""
What should this person eat?

- Height: {prompt_inputs["height"]}
- Weight: {prompt_inputs["weight"]}
- Goal: {prompt_inputs["goal"]}
- Dietary restrictions: {prompt_inputs["restrictions"]}
"""
```